Every Monday, a purchasing coordinator logs in to a supplier's ordering website that has no link to any AI tool, copies numbers from one page and types them into a form on another. Claude in Chrome is built for this gap. Many everyday tools connect to Claude, but many others do not, and Anthropic names internal dashboards, legacy systems and vendor portals as examples. Claude in Chrome gives Claude access to them through the browser itself. It can view the page she is on, read and type text, click links, navigate between pages and fill out forms. It does this using her existing logins, so the supplier site she is already signed in to is one Claude can work in.